The team behind a travel-itinerary planner built on Claude already has a script that loops over sample trip requests, calls the app and saves the answers. They want a readable report of scores, and they worry that getting one means abandoning the script.

That script is an eval harness: the code that runs an app over test inputs. In the `/claude-api build-eval` workflow, an existing harness stays in place and is not replaced by the workflow's scaffold. It gets a thin adapter that emits two outputs, `results.jsonl` and a `traces/` directory, in the shape defined by `report/SCHEMA.md`.

This is enough because that output shape is the only contract the eval report needs. The travel team keeps its loop as written, adds the adapter to translate what the script produces into those outputs, and can then build the report from them.